**What `{"type": "between_tools"}` changes on Claude Sonnet 5.5**

The `between_tools` thinking type turns off up-front thinking on Claude Sonnet 5.5 in the Claude API. With it, the model does not think before responding, and the short updates it writes between tool calls are returned as thinking blocks. Send it at `high` effort or below:

```json
{
  "thinking": {"type": "between_tools"},
  "output_config": {"effort": "high"}
}
```

It takes the place of `{"type": "disabled"}`, which Claude Sonnet 5.5 rejects.